A startup's chief financial officer looks at a five-year forecast and finds the operating margin moving in a way no real company would show. Checking the sales and marketing line, he sees it is calculated from profit after cost of goods.

The dcf-model skill in Anthropic's financial-services repository tells Claude that operating expenses such as sales and marketing (S&M) in a discounted cash flow (DCF) model must be projected as a percentage of revenue, not gross profit. It contrasts the two formulas:

```
S&M: =E33*0.15    // E33 = Gross Profit (WRONG)
S&M: =E29*0.15    // E29 = Revenue (CORRECT)
```

The reasoning is that operating expenses scale with revenue. Tying them to gross profit produces an unrealistic margin progression and, in the skill's words, is "Not how businesses actually operate".